The WebSocket server type gives a Claude Code plugin real-time bidirectional communication with a Model Context Protocol (MCP) server. It is configured with `"type": "ws"`, a `url` and `headers`. The plugin-dev mcp-integration skill uses a `wss://` address in its example and lists the use cases as real-time data streaming, persistent connections, push notifications from the server and low-latency requirements.

```json
{
  "realtime-service": {
    "type": "ws",
    "url": "wss://mcp.example.com/ws",
    "headers": {
      "Authorization": "Bearer ${TOKEN}"
    }
  }
}
```